A freelance bookkeeper, Tomás, is browsing the Claude marketplace on behalf of a client who owns a bakery. He sees an entry called ActiveCampaign and does not know what kind of product it is.

The listing answers this in its own words. It calls ActiveCampaign "the AI marketing platform for growing businesses." That phrase is how the listing presents the product, so Tomás should pass it on as the listing's description. The rest of the entry fills in what the label means in practice: the connector is offered for creating, editing and sending email campaigns, building automations, managing a sales pipeline and organizing contacts. Tomás can tell the bakery owner that it is a marketing tool, and that the marketplace offers a way to connect it to Claude.